# Checklist: setting up Claude invoice details before you are billed

Use this checklist for a Claude Pro, Max, or Ultra plan purchased on the web when the invoices need to show particular details. Timing matters, because Anthropic can't edit or reissue an invoice after issuing it. Any change to billing details affects future invoices only.

**1. Review the name and address on your payment method.** The invoice takes both from the payment method as it stood when the invoice was issued.

**2. Decide whether a different name should appear.** To show something else, such as a company name, check "Use a different name on invoices." The option is available when you add or update your payment method in **Settings > Billing** (claude.ai/settings/billing).

**3. Confirm that the address is the right one for tax.** The payment method's address becomes your billing address, and Anthropic calculates tax from the billing address. One address therefore determines both what is printed on the invoice and how tax is worked out.

**4. Add a tax or VAT ID if you have one to show.** A paid Claude account accepts a tax or VAT ID as part of its billing details.

**5. Finish before the next charge.** Details saved now appear on the next invoice. An invoice you have already received keeps the information it was issued with.